Rosalind keeps the books for a small landscaping firm and has started handing Claude file-processing jobs in Cowork. One afternoon a shell command that tries to fetch something from the web fails, although the same address opens fine in her browser. She wonders why her laptop can reach it and Claude's command cannot.

The explanation is where the command runs. When a Cowork task runs on your computer, Claude executes its shell commands inside a virtual machine (VM), and the network settings determine which hosts those commands may contact. Rosalind is on an individual plan, so she checks **Settings > Capabilities**; on Team and Enterprise plans an admin controls this in **Organization settings > Capabilities**. Being reachable also doesn't always mean full access. Some hosts, such as `github.com` and `registry.npmjs.org`, are download-only in a task unless every site is allowed.